**Q: We run a single long-lived `EnvironmentWorker` and call `run()`. Nowhere do we touch the work item's secret. Did we miss a step?**

No step is missing. In Claude Managed Agents self-hosted sandboxes (beta), the secret is the per-session credential that Anthropic can attach to a claimed work item. A worker that both claims sessions and runs them in the same process hands that secret along internally. `EnvironmentWorker` with `run()` (`Run()` in Go) works this way, and so does `ant beta:worker poll` when you leave off `--on-work`.

Forwarding becomes your responsibility only once your own code stands between claiming and running. A spawn script passed to `--on-work` is one example, and an SDK poller loop that launches containers is another.